**I set `max_retries=0` only so my Claude fast mode 429s would fail quickly. Now overloaded errors reach my users too. Doesn't that setting affect only rate limits?**

It reaches further than that. In the Anthropic SDK, a retry count of `0` (`max_retries` in Python) turns off automatic retries for other transient failures as well, including overloaded errors and internal server errors. It isn't limited to the rate limit errors that trigger your fallback from `speed: "fast"` to standard speed.

Your own code has to take over that job and resend the request after such errors. In Python, catch `anthropic.APIStatusError` and `anthropic.APIConnectionError`, re-raise status errors whose `status_code` is below 500, and resend the others for a limited number of attempts.